**Quick one for a feature comparison table I'm filling in: HIPAA column for Managed Agents dreams, yes or no?**

No. Dreams, the research-preview feature in which Claude reviews past sessions and produces a reorganized memory store, are not eligible for HIPAA. Enter the same value for any other Claude Managed Agents rows in your table, because the ineligibility applies to all Managed Agents sub-features rather than to dreams alone. Keep it distinct from the zero data retention (ZDR) column if you have one. Dreams are not eligible for ZDR either, but that status has an exception for self-hosted Managed Agents under Legacy ZDR, and the exception is stated only for ZDR.